**My impression was that Claude's Files API in Ruby is just upload and download, with no way to see or remove what's there. True?**

That's too narrow. Alongside `upload` and `download`, `client.files` in the Anthropic Ruby SDK offers three more methods. `list` enumerates files, and it works with `auto_paging_each` for stepping through paged results. `retrieve_metadata` fetches a file's metadata. `delete` removes a file. That makes five methods in total on `client.files`: `upload`, `download`, `list`, `retrieve_metadata` and `delete`. The Claude Files API is out of beta, so none of them needs a beta header, as long as the Ruby SDK is at version 1.64.0 or later.